An alert that fires when a Claude Enterprise member's running spend suddenly shows zero may be reacting to a gap in data. The Spend Limits API might report `"0"` while the spend reading is temporarily unavailable, which is why the figure is informational and not transactional. Normally it totals the member's spend from the start of the current period in minor currency units, possibly fractional, for example `"41280.125"`. The field is `period_to_date_spend`.